The Savri Claude Connector, which gives Claude tools for working with the Savri web analytics platform, uses OAuth 2.0 with PKCE as its authentication method. The practical result for the user is that there are no API keys to copy when connecting Claude to Savri. Savri states this in its listing in the Claude marketplace on claude.com.